**Q: My Python agent kicks off sub-agents in the background, I read the response, I disconnect, and the background results never show up. Where do they go?**

They can be lost when you disconnect. In the Claude Agent SDK for Python, background work that Claude started could silently disappear on `disconnect()`. Version 0.2.194 added an option for this case, `wait_for_background_agents`. With it enabled, `receive_response()` does not stop reading at the `ResultMessage` if background sub-agents are still running. It keeps reading and yields each sub-agent's results as that sub-agent finishes. You have to enable the option to get this behavior, so check that you are on 0.2.194 or later and that it is turned on.